Claude Haiku 5.5 is a small model from Anthropic, announced in the Claude changelog as the company's new small model. Anthropic describes it as cheaper, faster and more capable than any small model it had shipped before. A Messages API request selects it by setting the model to its API model ID:

```
claude-haiku-5-5
```

The announcement compares its running cost with that of Claude Haiku 4.5.